Outtake is the company behind a fleet of cyber agents built to identify and dismantle threat networks. The networks in question operate across fake executive profiles, cloned websites and fraudulent apps. Outtake built the fleet as a way of fighting back against a shift it was responding to: AI is making it cheaper and faster for bad actors to operate online.